# How to set up the Claude Academy MCP chatbot (cli_project.zip)

These steps prepare the Python command-line chatbot used in the Claude Academy course "Claude with Google Cloud's Vertex AI". The chatbot is the course's project for learning the Model Context Protocol (MCP).

**1. Get the starter code.** Download `cli_project.zip` from the lesson's Downloads area, extract it to the development directory you prefer, and open your code editor in the project folder. A `README.md` inside the project gives detailed setup instructions. A second archive, `cli_project_COMPLETE.zip`, holds the finished version and is meant for checking your work.

**2. Add your key.** Put your Anthropic API key in the project's `.env` file, replacing the placeholder text with the real key:

```bash
ANTHROPIC_API_KEY="your-api-key-here"
```

**3. Install the dependencies.** You can use UV or pip. UV is the recommended choice.

**4. Start the program.** In a terminal, navigate to the project directory and run the command that fits your setup:

```bash
# If using UV (recommended)
uv run main.py

# If using standard Python
python main.py
```

**5. Confirm that it works.** A chat prompt should appear. Type a simple question, for example "what's 1+1?", to verify that everything is working correctly before you move on to the rest of the course.